Scanning a large diff in anthropics/anthropic-sdk-csharp, Viktor jots down three oddities: an operator that silences a null warning in a test, a suppressed compiler warning, and a conditional compilation block with only one branch. He checks REVIEW.md before posting them.

The repository's own rules tell reviewers not to report these three patterns:

- a null-forgiving `!` in `src/Anthropic.Tests`
- `#pragma warning disable CS0809` around an `[Obsolete(..., true)]` override on a platform client, which is a class deriving from `AnthropicClient`
- a target-framework `#if` with no `#else` that only adds an overload, or passes an argument `netstandard2.0` lacks

Each entry has a condition, so Viktor verifies them. The `!` is in the test project, the pragma wraps such an override on a platform client, and the `#if` only adds an overload. He reports none of the three.